`default_header`, a method on the Anthropic Rust SDK's Bedrock client builder, sets the `anthropic-version` value that Claude models numbered 4.6 or lower require on Amazon Bedrock. Place it before `.build()?`:

```rust
use anthropic::platforms::bedrock;

let client = bedrock::ClientBuilder::from_env()
    .region("us-west-2")
    .default_header("anthropic-version", "bedrock-2023-05-31")
    .build()?;
```

The chain begins with `from_env()`, which relies on the default AWS credential providers, for instance `~/.aws/credentials` or the `AWS_ACCESS_KEY_ID` and `AWS_SECRET_ACCESS_KEY` environment variables.